The target state, in Anthropic's forward deployed engineering (FDE) agent playbook, describes the workflow as it should run once an agent is part of it. It specifies which steps the agent takes, which stay with people, what those people will do differently, where a person reviews the agent's work, and what happens to a case the agent cannot handle. The FDE team suggests reimagining the end-to-end process this way before designing the agent's architecture, and planning early how it will fit with the related workflows that depend on it.